A developer leaving Claude Sonnet 5, Sonnet 4.6, Sonnet 4.5, Sonnet 4 or Haiku 4.5 for Claude Sonnet 5.6 does not have to wait for new conversations before updating the system prompt or tools; the update can accompany the switch. A conversation may, however, already contain thinking blocks from a model with preserved thinking. On Claude Sonnet 5.6, the Messages API verifies that the content ahead of a returned thinking block is unchanged, so such a conversation needs one more action: dropping the failing blocks.